Recording an accepted risk on a claude.ai security control cannot be automated with the Compliance API. The same limit covers the values Completed and Failed, since the API's access to these statements stops at reading. Each statement has to be saved by a person who can attest, working on the Security posture page in Organization settings. These person-made statements about a control are what Security posture calls attestations.